# Briefing for Workspace Admins: the Common Room Plugin

**What you control.** The Common Room plugin for Claude needs the Common Room MCP server, `mcp.commonroom.io/mcp`, connected and authenticated, since that server is its primary data source. Three capabilities depend on a workspace admin: sequence enrollment, call lists and CRM export. You turn them on under Settings → OAuth clients → Allowed actions. Separately, the `roi-attribution` skill needs Salesforce opportunities mapped into Common Room.

**How those actions run.** The `contact-actions` skill assembles an audience from named contacts, a segment, a filter or a signal, then adds exclusions. The user sees a count and a sample in preview. After a single approval, the contacts go into a sequence or campaign, onto a call list, or out to the CRM. The skill reports the result for each contact and gives fixes for failures.

**Where the contacts originate.** The plugin's README describes two streams. Data from your connected CRM, product, community and website tools is processed by Common Room on your company's behalf, under its agreement with your company. Enrichment and Prospector data rests, by the README's account, on Common Room's legitimate interests in providing business contact data, whether it comes from licensed vendor datasets or publicly available sources.

**What individuals can request.** The README says people who appear in Common Room's enrichment database have the right to ask for deletion from that database under applicable privacy laws. Requests to opt out of the sale of data go through the Zoom Common Room data subject rights request form (zoom.us/dsar-form). California offers the Delete Request and Opt-Out Platform (DROP), where one deletion request reaches all registered companies, including Common Room.